**Leaving callers' requests alone and tolerating unknown fields**

When an enum member, union variant or field turns up that the current version of the Anthropic SDK for PHP does not recognize, SDK code should not fail on it. Nor should it validate, reorder, default or drop any part of a request that the caller assembled, or duplicate on the client a validation the API already performs. A change that does any of these is reported as "Important" in code review, following `REVIEW.md` in the anthropics/anthropic-sdk-php GitHub repository.